**Right now my Claude integration on Amazon Bedrock has one datetime tool. If I add several more, will I have to restructure the conversation loop for each one?**

The loop can keep its shape. A tool use loop for Claude on Amazon Bedrock that is based on the stop reason asks a single question on each pass: is the value `"tool_use"` or not? If it is, the loop runs the requested tools, adds the results to the conversation and calls Claude again. If it isn't, the loop exits.

That check doesn't depend on which tool Claude wants or how many you offer, so the same loop handles any combination of tool use and direct responses. This is why the pattern scales well as the set of tools grows.